Elise, a full-stack developer, set up Claude Code to run her project's entire test suite after every file edit. It sounded safe. Now a session that makes thirty small edits spends most of the afternoon waiting on tests.

Her setup is a hook, and the cost comes from how hooks fire. A Claude Code hook runs on each action that matches it. Most of Claude's actions are file edits and shell commands during implementation, so the build phase is where hooks can end up firing most often.

Build-phase hooks should therefore be fast and scoped to the file that changed. Heavier checks, such as the full test suite, belong at the commit or the pull request. Elise changes her edit hook to run the formatter and linter on just the edited file, and she moves the complete suite to a check on the PR.